The number is right and the unit is wrong: that is the bug report on the desk of Tobias, who maintains a driving-school app that reads dashboard photos through the Claude Messages API. The Claude Cookbook's vision best-practices notebook (May 8, 2024), whose Python code sets the model to `claude-opus-5-5`, recorded the same symptom. Asked "What speed am I going?" about a speedometer at 140 miles per hour, Claude first answered 140 kilometers/hour.

The fix was few-shot prompting, meaning solved examples placed ahead of the real question. The notebook added two exchanges: an image at 70 with the `assistant` reply "You are going 70 miles per hour." and an image at 100 with the reply "You are going 100 miles per hour." Shown the 140 image afterward, Claude answered 140 miles per hour. Tobias can add two such exchanges from his own dashboards, knowing the technique doesn't always work.